**`user.message` events that point to an uploaded file**

A `user.message` event in Managed Agents can refer to a file that was uploaded earlier through the Files API. The event carries an `image` or `document` block, and that block holds the upload's `file_id`, the unique identifier returned when the file was uploaded. This is one of two ways to hand an upload to a session. The other mounts the file as a session resource, which places it in the session's sandbox under `/mnt/session/uploads`, where it is read-only.